**Are the version and beta headers mandatory when fetching a Managed Agents session on Amazon Bedrock? I assumed both were required.**

Both are listed as optional. Get Session (Amazon Bedrock), the beta Claude API call at `GET /anthropic/v1/sessions/{session_id}`, accepts two optional headers. The first, `anthropic-version`, takes a string. The second, `anthropic-beta`, takes an array of `AnthropicBeta` values.

Anthropic's reference example for this endpoint includes both of them, with these values:

```bash
-H 'anthropic-version: 2026-10-21' \
-H 'anthropic-beta: managed-agents-2026-04-01'
```

If you want your request to match that example, send version `2026-10-21` and the beta value `managed-agents-2026-04-01`.